**Check loaded config before debugging OAuth**

Before digging into OAuth logic, a developer should confirm through a health/config endpoint which configuration a Zoom Team Chat app actually loaded. This advice, from the Zoom plugin's Team Chat troubleshooting guide in anthropics/knowledge-work-plugins, targets an app that works locally but not in production because it picked up the wrong `.env` file. It matters for apps that split settings by mode, with one file at `project/team-chat-api/.env` and another at `project/chatbot-api/.env`, for example. Such per-mode env files must be loaded explicitly at runtime.